**Lifecycle sketch: from a rotating JWT on disk to a Claude API bearer token**

A long-running service that uses the Anthropic SDK with Workload Identity Federation (WIF) handles its credential in stages.

**Stage 1: the identity provider issues a JWT.** The service's platform projects an OIDC JWT into a file and rotates it over time. `ANTHROPIC_IDENTITY_TOKEN_FILE` holds the path, such as `/var/run/secrets/anthropic.com/token`. Platforms that inject the JWT as an environment variable use `ANTHROPIC_IDENTITY_TOKEN`, which holds the literal string, such as `eyJhbGciOiJSUzI1NiIs...`.

**Stage 2: the SDK requests a trade.** Working from environment variables, the SDK composes a JSON request to `POST /v1/oauth/token` under the RFC 7523 `jwt-bearer` grant. The application writes none of it.

**Stage 3: Anthropic replies.** The response has the standard OAuth 2.0 shape from RFC 6749 §5.1. The string `access_token` begins with `sk-ant-oat01-`. The string `token_type` is always `Bearer`. The string `scope` reports the OAuth scope that the matched federation rule grants, and the integer `expires_in` counts the seconds until the token expires.

**Stage 4: the token authenticates requests.** It travels in this header:

```text
Authorization: Bearer <token>
```

The token is short-lived and is scoped to the workspace chosen during the exchange, such as the one that `ANTHROPIC_WORKSPACE_ID` named.

**Stage 5: another exchange happens.** Each exchange reads the JWT file afresh, so a rotation since Stage 2 is picked up. A workspace change also leads here: editing `ANTHROPIC_WORKSPACE_ID` does not move an existing token, and the service needs a new exchange before it can act in the other workspace.